**Q: I'm new to this. I attached our Amazon Bedrock guardrail to the Claude apps gateway, but one of its filters never seems to do anything. Is something switched off?**

Input tags are the likely cause. Amazon Bedrock applies some guardrail filters only to tagged input, and by default the Claude apps gateway adds no input tags to prompts. Such a filter doesn't run on traffic through the gateway.

To add the tags, set `input_tagging` in the upstream's `guardrail` block in `gateway.yaml`, which requires Claude Code v2.1.316 or later on the gateway server. Amazon Bedrock's documentation on input tags says which filters depend on them. It also says every filter stops evaluating untagged content once a request carries tags, so try the setting on a test gateway first.